**Unattended sessions that stalled after a slow hook**

An unattended Claude Agent SDK session that halted and waited for input after a slow pre-tool hook showed a behavior of older Claude Code releases. In those releases, a callback that missed its deadline was presented to Claude as though the user had rejected the tool call, so the session paused for a person who was not there. The affected event was `PreToolUse`, and the affected versions were those of Claude Code before v2.1.210.